A tenant reports a dripping faucet and wonders why the office can't simply answer "someone is on the way" within a minute.

Anthropic's case study of AppFolio, a real estate software company that uses Claude, describes what happens on the other side of that message. Property management communication requires more than quick responses. Managers must maintain detailed records of every interaction, understand complex residential histories, and make quick decisions about maintenance dispatch.

Even a simple maintenance request might involve several steps: checking for duplicate tickets, reviewing maintenance history, and coordinating vendor schedules, all while keeping communication with the resident clear and professional. The study says thousands of these interactions happen monthly, so property managers needed a way to maintain quality while scaling their response capabilities.